`Notification` and `MessageDisplay` are two Claude Code hook events concerned with what the user is shown. `Notification` fires when Claude Code sends a notification. `MessageDisplay` is a display-only event that fires while assistant message text is displayed, running as that text streams. A hook is a user-defined handler that Claude Code executes automatically whenever its event fires and its matcher matches.